# Decision guide: which Claude Platform Organization API endpoint answers the question?

Each question below maps to a `GET` request in the Claude Platform Organization API.

**What Messages API rate limits does the organization have?**
Call `GET /v1/organizations/rate_limits`, the operation named List Organization Rate Limits.

**How much can each member spend, and how much have they spent so far?**
Use `GET /v1/organizations/spend_limits/effective`. It lists every member's effective spend limit together with period-to-date spend.

**What are the organization's Compliance Settings?**
Retrieve them from `GET /v1/organizations/compliance_settings`. Changing them takes a `POST` to the same path.

**Which RBAC Roles exist, and what do they allow?**
An RBAC (role-based access control) Role grants permissions, and three endpoints describe roles. `GET /v1/organizations/rbac_roles` lists the roles in the organization. `GET /v1/organizations/rbac_roles/{rbac_role_id}` fetches one role by ID. Adding `/permissions` to that path, as in `GET /v1/organizations/rbac_roles/{rbac_role_id}/permissions`, lists the permissions the role grants.

**Which chat projects were active on a particular day?**
Per-project activity is at `GET /v1/organizations/analytics/apps/chat/projects`.

**How were connectors or skills used on that day?**
Connector usage is at `GET /v1/organizations/analytics/connectors`, and skill usage is at `GET /v1/organizations/analytics/skills`. The first reports per connector and the second per skill.

The chat project, connector and skill endpoints share two traits. Each reports on one given day, and each uses cursor-based pagination.